**Q: Our edge proxy logs JA3 and JA4 values. The requests that Anthropic sends to our MCP server have shown a consistent value so far. Can we match on it?**

Don't build a rule on it. JA3 and JA4 are TLS fingerprints, and the fingerprint of requests that Anthropic sends to your systems can change at any time through a software update on Anthropic's side. A rule that matches today could stop matching after such an update.

Anthropic's fixed outbound IPv4 ranges, `160.79.104.0/21` and `153.61.208.0/20`, are different in that they don't change without notice. They only show that a request came through Anthropic, since all customers share them, so they can't serve as your sole access control either.